**One 503 during a homework session**

A student's question to a math-practice app fails once, and the on-call developer finds a 503 in the logs saying the workspace's key "could not be reached." Her first instinct is to rewrite the key's permissions.

The simpler step comes first. Her workspace on Claude Platform uses customer-managed encryption keys (CMEK), meaning the key lives in her company's key management service. The error is `cmek_key_unreachable`: Anthropic couldn't reach that key. The fix is to retry the request, and the message itself says "Try again shortly."

This differs from `cmek_key_disabled`, a 400 error in which the key management service refused Anthropic's call. If `cmek_key_unreachable` keeps appearing after retries, she should confirm that the key is available in the key management service, or contact Anthropic support.